When a Zoom app has to view the team chat messages of the current user, it may need to fetch a single or forwarded message, pull up a thread, or list that user's messages and chat sessions. It may also need the user's reminders, bookmarks and scheduled messages. All eight of those viewing APIs fall under one classic OAuth scope, `chat_message:read`, according to the `classic-scopes.md` reference that ships with the Zoom plugin for Claude in the anthropics/knowledge-work-plugins repository.